### `evaluated_permission` sets the number of client replies

`evaluated_permission`, read from an `agent.custom_tool_use` event in Claude Managed Agents, determines which events the client sends back for that custom tool call.

| Situation | Events the client sends |
|---|---|
| `"allow"` | `user.custom_tool_result` |
| `"ask"`, approved | `user.tool_confirmation`, then `user.custom_tool_result` |
| `"ask"`, rejected | `user.tool_confirmation` with `"deny"` |
| evaluated as deny | none; the server answers |

In the Python SDK, each reply goes through `client.beta.sessions.events.send`, and `anthropic` 2.19.0 is the first version with permission policies on custom tools.